**Design note: keeping a data-driven presentation inside PowerPoint**

*Goal.* A team keeps its project information in a connected tool and presents from it. It wants to go from raw information to finished findings without switching between applications.

*Approach.* The team uses Claude for PowerPoint, an add-in that can pull data in from outside sources and help analyze it directly in the deck. The link to the outside tool is a connector, meaning an integration that gives Claude direct access to a platform such as Confluence.

*Flow.*

1. **In.** Claude pulls data from the connected source and builds slides from it.
2. **Analyze.** Claude helps examine the data within the presentation and surfaces insights, so that the slides carry presentation-ready findings.
3. **Read back.** The author asks Claude to read the entire presentation and summarize the argument that it makes, slide by slide. Comparing that summary with the intended message shows whether the deck says what the author meant.
4. **Out.** When the work is finished, Claude can write back to the connected tool.

*Roles.* Slide generation, formatting, layout and restructuring are mechanical tasks, and Claude handles them. The author decides what story the presentation tells and keeps control of the output. Step 3 supports that role, because it gives the author an account of the argument as the slides currently present it before anything is written back in step 4.